Picture an Azure VM with a system-assigned identity and two user-assigned ones, where the Anthropic federation rule for Claude API access names one of the latter. A token request that does not say which identity it wants falls back, without warning, to the system-assigned one, so the rule's `oid` check fails. Had no system-assigned identity been enabled, the request itself would have failed once the second user-assigned identity was attached. The fix, which Azure recommends always applying, is the parameter `client_id=<IDENTITY_CLIENT_ID>`.